The Quickstart section of the pull request template in the anthropics/claude-quickstarts GitHub repository is a list of four checkboxes. A quickstart is one of the repository's starter projects for building applications with the Claude API. Three boxes name projects, which are Computer Use Demo, Customer Support Agent and Financial Data Analyst, and the fourth reads N/A.

```markdown
## Quickstart
- [ ] Computer Use Demo
- [ ] Customer Support Agent
- [ ] Financial Data Analyst
- [ ] N/A
```